**Q: What kind of certificate authority qualifies for an MCP tunnel in Claude Enterprise? Short version, please.**

A root that is private, self-signed and dedicated to the tunnel. A root that you also use for other purposes misses the "dedicated" condition.

Two kinds of certificate authority (CA) fail the type requirement, and they fail differently. A publicly trusted root is refused by Anthropic. An intermediate CA is accepted at upload without an error, but if it's the only CA on the tunnel, each request fails. These rules apply when you bring your own certificates to the tunnel.